**A pairing session on the scope of a Claude API latency search**

Priya had drafted the plan for a measured latency search, the staged comparison of many speed changes ("levers") on an eval, for a Claude API extraction job. Tomás read it over her shoulder.

"It runs to four pages," he said. "Aim for one screenful. The owner needs to see what runs, the order, how long it takes, a price range and what they'll hold at the end. Add the levers in, the levers out, the measuring budget and the cost limit per task."

"How do I decide which levers go in?"

"Everything that suits the shape of this workload, anything the owner asked for by name, and anything newer that our usual list doesn't mention yet. Whatever you exclude gets its own line, with the reason written next to it."

Priya pointed at one line. "This one says 'not available'. I took that from our cached platform availability table."

"Fetch that lever's documentation page and check it there. The cached table alone won't do. The eval can overturn our other guesses, but it never gets a chance to fix a lever we skipped."

"The owner approved money for the measuring. Does that cover the paid levers?"

"No, those are two different numbers. The budget pays for running the tests. The cost limit per task says how much each task may cost, and we need it because the plan puts paid levers on the table. If the owner names no limit and hasn't said speed at any price, we price the paid levers, describe them, and mark them 'not tried: above your cost limit'. The exception is a pairing that could stay within the limit; that one we measure."

Priya added a question about the cost limit to the top of her draft.